**A `pdf-processing` evaluation in JSON**

`pdf-processing` is the Skill under test in this example of an Agent Skill evaluation, where `expected_behavior` holds rubric statements:

```json
{
  "skills": ["pdf-processing"],
  "query": "Extract all text from this PDF file and save it to output.txt",
  "files": ["test-files/document.pdf"],
  "expected_behavior": [
    "Successfully reads the PDF file using an appropriate PDF processing library or command-line tool",
    "Extracts text content from all pages in the document without missing any pages",
    "Saves the extracted text to a file named output.txt in a clear, readable format"
  ]
}
```

No built-in way to run such evaluations currently exists, though developers can create an evaluation system of their own.